**My impression is that repeating a small edit on each batch of drafts is a minor annoyance, not something Anthropic's outreach skill would count as a failure. Am I wrong?**

That impression doesn't match the skill's own guidance. The outreach-composer skill in Anthropic's small-business plugin has a gotchas file describing failure modes that lead owners to abandon it, and "making the same correction twice" is one of the listed entries. The file's example is an owner who has to strike "just following up" from every batch of drafts. That owner decides the skill is not learning and returns to writing emails by hand. The remedy the skill prescribes is for Claude to record the correction in the shared voice profile and tell the owner it has done so.